"Knowledge and docs" is the type of connection that lets Claude Tag search the docs where answers live. Google Drive, Notion and Confluence are examples. A Slack channel must have this connection for Claude to search those sources. One exception applies: an answer drawn only from the channel's history requires no connection at all.